The Gradle task `:anthropic-java-detekt-rules:test` runs the unit tests for the custom detekt rules in the anthropics/anthropic-sdk-java repository. Those rules belong to the `anthropic-java-detekt-rules` module, which checks the house style of the Anthropic SDK for Java. The task is invoked through the `./gradlew` script and is one of the commands used while iterating on a rule:

```bash
./gradlew :anthropic-java-detekt-rules:test   # unit tests
```